**Is the fast-versus-full track in `aia-generation` hardcoded to something like the EU AI Act's risk categories?**

It is not. In Step 1 of this skill from the ai-governance-legal plugin (anthropics/claude-for-legal), the tier definitions and fast-track criteria come from your own practice profile, under the headings `## Use case registry` and `## Governance tiers`. The skill says explicitly that they do not come from any hardcoded regime-specific framework. The track is determined before intake begins. For the regulatory side, the skill has Claude research the applicable risk classification framework for each regime in your regulatory footprint, meaning the regimes the profile lists as applying to you.